**Allowing for a few minutes in an EFS onboarding flow**

An onboarding flow that expects everything to be ready the instant Anthropic approves a customer may check too early. On Claude Platform, once a customer that the platform marked for Enterprise Frontier Safeguards (EFS) is approved, feature activation typically finishes in seconds but sometimes runs to a few minutes. The values to watch are in the user profile, under `programs.efs.features`, where `active` usually appears for all of `human_review_exemption`, `storage`, `cmek`, and `data_retention_exemption`.